Rafael has built a team of Claude agents: one coordinator that hands work to a summarizer and a fact checker. He planned to keep only the fact checker on US model processing and leave the other two with no geography chosen.

Claude Managed Agents (beta header `managed-agents-2026-04-01`) does not permit that mix. In a multiagent roster, meaning the coordinator plus the member agents it works with, the `inference_geo` pin must agree across the board. Either the coordinator and every roster member are set to the same geography, or all of them leave it unset.

To get US processing, Rafael gives all three agents the same pin in their model config:

```python
model={"id": "claude-sonnet-5-5", "inference_geo": "us"}
```

If all are unset, each request resolves to the workspace's `default_inference_geo`. The agreement rule also applies to single-session overrides.